Updating one rate limiter for a workspace on the Claude API does not require resending the others. A request that names only `requests_per_minute`, for instance, leaves `tokens_per_day` and every other unnamed type at the value it already has. The named changes are `type` and `value` pairs, between 1 and 16 of them, each a `WorkspaceRateLimitUpdateValue`. Together they form the `limits` array in the body of Set Workspace Rate Limits, `POST /v1/organizations/workspaces/{workspace_id}/rate_limits/{rate_limit_id}`.